For weeks, Priya, a secondary school teacher, has felt that her gym sessions are going nowhere. Every workout is logged in Hevy, the mobile app she uses to record exercises, sets, reps and weights, but scrolling back through the entries tells her little about what to change.

With Hevy in Claude, she can have Claude analyse her workout history and give personalised feedback. The feedback is drawn from her own logged sessions rather than from general advice. The Hevy listing in the Claude marketplace offers a sample question that fits her situation exactly: "Based on my past 20 workouts on Hevy, what tips can you give me to improve?" Priya adds Hevy to Claude and asks that question, or a version in her own words.